Explaining a concept, demonstrating a product, teaching through a tutorial, marking a launch with a clip and filling a vertical 9:16 reel are five different video jobs. One plugin for Claude names all five in its marketplace listing on claude.com, as concept explainers, product demos, tutorials, launch clips and 9:16 reels. That plugin is Video Creation Skills.